A 200K context window, used for uploaded documents, background context and custom instructions covering every conversation in the workspace, comes with one of Claude's building blocks. Each such workspace is self-contained and keeps its own chat history and knowledge base. Anthropic calls the feature Projects, and its guide "Skills explained," dated March 5, 2026, says all paid Claude plans include it. That guide also notes that projects in Claude Code now work differently.